A CFO wants to see at a glance how much of the company's crypto is currently lent out, but a draft mapping puts lending activity in the same account as token trades. The tres-erp-rule-suggestions skill, part of the TRES Finance plugin for Claude Code, advises separating them: "Lending tags deserve separate clearing."

Specifically, transactions tagged LENDING LOCKUP or LENDING RETURN should get a dedicated "Staked Asset" clearing account and should not be lumped with SWAP/BRIDGE. A clearing rule in this skill sets `income_account` and `expense_account` to the same account. The stated reason for the split is visibility into assets deployed in lending protocols, which is the view the CFO asked for. The fix to the draft is to move the lending tags out of the SWAP/BRIDGE rule and point them at the "Staked Asset" account.